Both `renewed` (saved again with the same value) and `lapsed` (ended automatically) activities show a `status` equal to `previous_status` for a Security posture attestation in the Activity Feed of Anthropic's Compliance API. On `lapsed`, that shared value can be `completed`, `accepted_risk`, or `control_failed`. The two actions also interact: when someone saves the same value after a `lapsed` activity, the feed records the save as `renewed`, not `attested`.